**What `system.message` is for**

`system.message` is the Claude Managed Agents (beta) event for changing an agent's system-level guidance in the middle of a session, provided the agent's model supports it. Three cases are typical:

- **Persona:** the agent should take on a different role or voice.
- **Constraints:** the limits it works under have been revised.
- **Runtime context:** your application has fetched information after the session began, such as the user's current timezone.

Whatever you send applies to the accompanying turn and the turns after it.